**Q: `W/OUT` and `Δ` show `—` for one case in my plugin eval summary. Meaning?**

If the command also warned that runs "ended on an API error and scored 0 without grading", the dash marks an affected case. In a two-arm `claude plugin eval` run, Claude Code runs a case with your plugin and without it. `W/OUT` is the column for the no-plugin baseline, and `Δ` compares your plugin's runs against that baseline.

When a run of a case ends on an API error, such as a rate limit or a plan usage limit, that case prints `—` for both values. Find the run's error after `error:` on its progress line, or in the JSON result under `--json`, resolve the cause, and run the suite again.